If you know the body of the Claude API request that creates a memory store, you already know what its file contains. Write the same fields as YAML, as in `memory_stores/review-notes.yaml`:

```yaml
name: Review notes
description: Recurring issues and house-style decisions the reviewer has recorded between runs.
```

Environments follow the same rule, with their create bodies saved as YAML under `environments/` and memory stores under `memory_stores/`. These are the files that `ant apply` reads, starting with `ant` CLI 1.30.0.